**Recording a metric that has no per-row value**

Some measurements of a Claude-powered app cannot be attached to an individual eval row, because they exist only as aggregates: inter-rep consistency (how well repeated runs agree) or anything else calculated across cases. During hill-climbing with `/claude-api hillclimb`, these numbers still have to be verifiable if they influence which variant is recommended. Describing them in prose is not enough. They go into a table that compares the variants, which the full report viewer displays, and that table lives in `metrics.md`.